An application that calls the Claude API through the OpenAI SDK, or through any other client besides the Anthropic SDK, can still have its requests traced with OpenTelemetry. The option that handles this is API tracing, which works regardless of the client. SDK tracing would not see such traffic, since its coverage stops at clients using the Anthropic SDK.